Noor is designing a chat client and wants a small picture beside each action that a server offers. So far she has bundled her own images and matched them to identifiers by hand. The Model Context Protocol (MCP) lets servers supply the pictures: in the 2026-07-28 schema, a `Tool` has an optional `icons` field, a set of sized icons that a client can display in its interface. An entry looks like this:

```json
"icons": [
  {
    "src": "https://example.com/weather-icon.png",
    "mimeType": "image/png",
    "sizes": ["48x48"]
  }
]
```

Once Noor's client supports rendering icons, it MUST handle at least `image/png` and `image/jpeg` (and `image/jpg`). It SHOULD also handle `image/webp` and `image/svg+xml`. SVG scales well but requires security precautions, which she needs to plan for before enabling it. Because `icons` is optional, some tools will arrive without any.